**Comparing Salesforce Task, Event, Campaign, Case and User fields**

The API reference in the salesforce-api skill, part of the salesforce plugin in Anthropic's claude-tag-plugins repository, lists common fields for each sObject (a Salesforce object type). Five of those objects are easy to confuse when writing a query, because they name similar things in different ways.

| sObject | Label fields | Date fields | State fields |
|---|---|---|---|
| `Task` | `Subject` | `ActivityDate` | `Status`, `Priority` |
| `Event` | `Subject` | `StartDateTime`, `EndDateTime` | none listed |
| `Campaign` | `Name` | `StartDate`, `EndDate` | `Status`, `IsActive` |
| `Case` | `CaseNumber`, `Subject` | none listed | `Status`, `Priority`, `IsClosed`, `IsEscalated` |
| `User` | `Name`, `Username`, `Alias` | none listed | `IsActive` |

`Task` and `Event` are the closest pair. Both have `WhoId`, `WhatId` and `OwnerId`. On a `Task`, the reference notes that `WhoId` points to a Lead or Contact, whereas `WhatId` can point to any object. A task adds `Description`, and an event adds `Location`.

A `Case` links to other records through `AccountId` and `ContactId` and has an `OwnerId` as well. Its `CaseNumber` is generated automatically. The remaining common case fields are `Description`, `Origin`, `Type` and `Reason`.

Beyond the table, a `Campaign` has `Type` and two cost fields, `BudgetedCost` and `ActualCost`. A `User` also has `Email`, `ProfileId` and `UserRoleId`. The date names deserve attention in particular: an event uses `StartDateTime` and `EndDateTime`, and a campaign uses the shorter `StartDate` and `EndDate`.